Pilot invitations for the finance and legal teams are drafted, and Hannah, the program manager at an insurance company, needs a go/no-go list for Monday's meeting. The app is installed, but she is not sure what else counts as ready.

Before Claude Cowork, Claude's product for delegated multi-step work, opens to a pilot group, an administrator should confirm four things:

- One user has completed a real task end-to-end.
- OTEL dashboards, which show real-time telemetry exported from Cowork sessions, are live and receiving data.
- The plugin marketplace, if applicable, is seeded with at least the Anthropic plugins relevant to the pilot teams. Plugins package repeatable workflows.
- A support channel is live and escalation paths are documented.

Hannah finds that telemetry is flowing and the marketplace is seeded, but nobody has finished a real task and the escalation path is unwritten. She holds the invitations until both are done.